**Q: We renamed our products, but the old names are still in the tables, and "users" means three things. Does Anthropic's analytics skill deal with this kind of mess?**

It does, in the Business Context part of the warehouse skill skeleton Anthropic published on June 3, 2026. An Entity Disambiguation block, marked "MUST CLARIFY", lists terms that can mean several entities, including a one-to-many chain, and records which "users" identifier gives accurate counts and which ones inflate them. For renamed products, where deprecated aliases still appear as frozen values in the data layer, the rule is to "write with the new names, filter with the old". When Claude meets an unfamiliar term, it is told to search internal docs rather than guess.